**Decision guide: tool or hook in the Claude Agent SDK (Python)**

The Claude Agent SDK offers two ways to attach your own Python code to an agent. A *tool* is a capability offered to the model. A *hook* is a Python callback tied to a moment in the SDK's lifecycle. Three questions separate them.

**1. Who should decide when the code runs?** If the model should make that judgment in the middle of a turn, write a tool, because a tool runs whenever the model decides to call it. If the code should run at a fixed point regardless of the model's choices, write a hook, because the SDK itself triggers hooks.

**2. Does the model need to know the code exists?** A tool appears in the model's tool list, so the model is aware of it. A hook is invisible to the model.

**3. What job does the code do?**

| Need | Choose |
|---|---|
| A capability the agent needs, such as searching company news | Tool |
| Guardrails | Hook |
| Injecting context | Hook |
| Audit logging | Hook |
| Blocking dangerous operations | Hook |

After choosing a hook, pick the lifecycle event that it attaches to. The events are fixed, and they include `UserPromptSubmit`, `PreToolUse`, `PostToolUse` and `Stop`, among others. `UserPromptSubmit`, for example, fires every time a user message is about to be sent to the model.

Take a company-briefing agent as a test case. Fetching a company's financials is a capability that the agent uses when a request calls for it, so it is a tool. Adding the user's saved formatting preferences to every request should happen without the model asking, so it is a hook.